**Q: Newbie caching question. After our switch from Claude Sonnet 5 to Claude Opus 5.6, a teammate says our 600-token prompts can be cached. Do I have to rewrite anything?**

Your teammate is right, and no code change is needed. Prompt caching has a minimum cacheable prompt, meaning the shortest prompt that can be cached. On Claude Sonnet 5 that minimum is 1,024 tokens, so a 600-token prompt fell short. Claude Opus 5.6 halves it to 512 tokens, which your prompts clear.

Teams arriving from Claude Opus 4.8, 4.7, 4.6, 4.5 or 4.1 see the minimum drop to 512 tokens too. A prompt under 512 tokens is still too short to cache on Claude Opus 5.6.